"Why does the PDF open in the report while the Word file only downloads?" The question comes from a developer evaluating a Claude grant-writing assistant that returns proposals in several formats.

The claude-api skill's full eval report viewer (`build-report.mjs`, used by `/claude-api build-eval`) picks a display from each attachment's `kind`:

| `kind` | Display |
|---|---|
| `image`, `svg` | inline |
| `html` | sandboxed, scrollable iframe |
| `pdf` | the browser's native viewer |
| `json`, `text` | a `<pre>` block |
| anything else (`file`: docx, pptx and so on) | download chip |

The Word proposal falls into the last row, so the download chip is the expected result and not a bug in the runner. Every attachment, whatever its kind, has a Hide/Show toggle. The lite builder, `build-report-lite.mjs`, renders no attachments of any kind and links the trace file.